**How early cleanup loses data after a storage switch**

Deleting the previous bucket too soon, or cutting Anthropic off from it too soon, can lose data that was only just generated. The cause is a delay: after you select a different bucket for a workspace, writes may still reach the previous one for some time. The arrival of objects in the replacement doesn't rule this out. The data at risk is new Sealed Safety Data, and the delay is part of changing a customer-owned bucket in Enterprise Frontier Safeguards (beta) on Claude Platform.